A veterinary clinic chain answers pet owners through a chat built on Claude's Messages API, and it is now moving appointment follow-ups to Managed Agents. The chat's refusal handler saves money when it re-asks a second model, and the developer wants to paste that handler into the new project.

The saving comes from fallback credit, a beta feature in which a refusal returns a token that lowers the cost of retrying on another model. It belongs to the Messages API alone and is not available with Managed Agents. The chat can go on sending the `fallback-credit-2026-07-01` beta on both the first request and the retry, with the refusal's `fallback_credit_token` on the retry. The Managed Agents project cannot reuse that code. Its refused turns are handled the way Claude Platform's Refusals and fallback guidance describes.